Finding out whether a domain is available, comparing prices and beginning the purchase can all happen in a conversation with an AI, while paying remains a task for the user on the Muumuu Domain site. That division between conversational steps and user-completed payment is how GMO Pepabo describes its plugin for the Muumuu Domain registration service, listed in the Claude marketplace as MuuMuu Domain.